A platform engineer at an online retailer has been told to bring down what the company spends on Claude, and her manager wants a list of options by Friday. She needs to know which levers are worth studying first. Anthropic's on-demand webinar "Building on the Claude Platform: Claude Fable 5 and model orchestration patterns" includes cost management among the things that attendees learn, and it names four ways to manage cost. The first is effort levels, the second is prompt caching, the third is batch processing, and the fourth is task budgets. Her list for Friday can take those four as its headings, with the session as the place where Anthropic covers them alongside model choice and orchestration.